**How to prepare Claude Cowork for NDA triage**

These steps set up Claude Cowork to check inbound NDAs against your team's playbook, so that standard agreements go out for signature and counsel sees only the exceptions.

1. **Add the Commercial Legal plugin if you can.** It ships with `/review` and other commercial-contracting skills. If your admin manages plugins and this one isn't available yet, skip the step, because the NDA triage prompt works without it.

2. **Connect your tools.** Add one connector for each tool that Claude should use. For this workflow, those include Google Drive and Microsoft 365, with DocuSign as an optional addition. You control the permissions and access.

3. **Gather your reference documents.** Place your standard mutual NDA template and your NDA playbook together in one folder on your machine. An intake folder with one inbound agreement might look like this:

```
NDAs / Intake
  mutual-nda-northwind.docx
  nda-playbook.pdf
  standard-mutual-nda.docx
```

4. **Make it the working folder.** In the Claude desktop app, click **+ Add folder** and select it. Claude reads from this folder and writes the triage card, its record of the screening result, back to the same place. Since the template and playbook are there, the phrase "our standard" in your prompt refers to your own positions on term, law and carve-outs instead of a generic checklist.

5. **Save the folder as a project.** The playbook and template are then loaded once, and every NDA that arrives afterward runs against the same project knowledge.